**`person_actor` callers and Amazon Bedrock session roles**

`person_actor` refers to a caller who signed in through an identity provider. Such a caller cannot name a role when creating a Claude Managed Agents session on Amazon Bedrock (beta): a request holding `execution_identity` or `role_arn` fails. Both must be left out, and `agent` must contain only the ID of an agent that has an `execution_identity`. The session then runs as the agent's role. If the agent has no role, the request fails with a 400 error.

```json
{
  "agent": "<ID of an agent that has an execution_identity>",
  "environment_id": "<sandbox ARN>"
}
```